`/claude-api`, when typed, invokes the `claude-api` Agent Skill by hand. That skill is Claude's reference for the Messages API and Claude Managed Agents (beta). The command can stand alone, or it can be followed by a subcommand or by prose. Manual invocation works in any environment where the skill is installed. The bare form and a subcommand form look like this:

```text
/claude-api
```

```text
/claude-api managed-agents-onboard
```